`runner.Params` holds the request parameters of the Go SDK's tool runner, the beta helper that loops over Claude API tool calls, and it is a public field. A value assigned between two calls to `NextMessage(ctx)` applies to the next API request. Editing the field has no effect on history handling. The Go runner, unlike the runners in other SDKs, appends the assistant message and tool results unconditionally.

```go
message, err := runner.NextMessage(ctx)
if err != nil {
	log.Fatal(err)
}
if message != nil {
	// Applies to the next request. The append still happens.
	runner.Params.MaxTokens = 2048
}
```